**Q: I'm new to this and a bit nervous. If Claude is connected to Breezing and Breezing sees our wallets, then Claude could send our crypto somewhere, couldn't it?**

It could not. The Breezing connector for Claude cannot move funds. Breezing, which is crypto accounting software, reads blockchain and exchange data through public addresses and read-only exchange keys, and it has no ability to sign transactions or transfer assets. What Claude can do through the connector is accounting work on the imported data, such as listing wallets and balances, categorizing transactions, running net gain or loss calculations, and triggering the sync to your accounting platform.